# OAuth token revoked or expired in Claude Code

```text
OAuth token revoked · Please run /login
Please run /login · API Error: 401 OAuth access token has expired ...
```

Both Claude Code errors mean the saved login is no longer valid. Run `/login` at the Claude Code prompt to sign in again. The same two messages appear when authentication uses a long-lived token in the `CLAUDE_CODE_OAUTH_TOKEN` environment variable and that token expires or is revoked. A saved login that was already cleared after a failed refresh is a different case, the `Login expired` error.